Errored and truncated attempts get their own count on a custom hillclimb results page, placed beside the mean scores. They are never included in those means. The page reports on variants of a Claude app tried against an eval round by round, and its means are taken per case over status-ok reps (repeated runs of a case), then over cases, so the figures agree with `report.html`.